**Why is `slack_channel_id` empty on every row for my Claude Console org, even when I group by it?**

That dimension applies only to Claude Enterprise organizations. The Usage and Cost Analytics API (beta) serves both organization types, but its dimensions differ in reach. Dimensions such as `model` and `actor` apply to every organization, some such as `api_key_id` apply only to Claude Console organizations, and others such as `slack_channel_id` apply only to Claude Enterprise organizations.

When a dimension doesn't apply to your organization, it is `null` on every row, and its filter matches nothing. A few behave differently and return an error instead: `rbac_group_id`, `organization_id`, `claude_project_id`, project tags, and chat and session tags.